`disabled_reason` is a string field on a Claude API organization webhook endpoint, a beta resource created with `POST /v1/organizations/webhooks` and the header `anthropic-beta: webhooks-2026-10-07`. It states why Anthropic disabled the endpoint automatically. The field is an empty string in two situations: when the endpoint is enabled, and when the organization disabled the endpoint itself. An empty value alone therefore does not show that deliveries are being sent; the `state` field shows that.